Now and then, a garbled identifier shows up in the logs of a board-game shop's stock checker: a request from the model to move to another tab, with an empty string or an embedded newline. The code, built on `claude-haiku-5-5`, ignores the oddity and returns its usual tab list.

In the Claude API's browser use tool (`browser_toolset_20260801`), that input matters because the API copies it into the confirmation. `switch_tab` yields `Switched to tab {tab_id}` and `close_tab` yields `Closed tab {tab_id}`, both filled from the call's `input.tab_id`.

So the executor, meaning the application code that runs each call, checks the value first. An empty `tab_id`, one beyond 4,096 characters, or one containing control characters (newlines included) or Unicode line or paragraph separators should get an error result: error text, `is_error: true`, and no `browser_state` tab-inventory block.